Rafael is drafting a system prompt for an agent that follows repository pushes. His draft has a long paragraph telling the model to remember to check for news regularly and to decide whether checking, streaming or callbacks would work best.

With the MCP Events extension, that work doesn't belong to the model. SEP-3415 (created 2026-10-05, for protocol revision `2026-07-28` and later) defines three delivery modes: poll with `events/poll`, push with `events/stream` and webhook with `events/subscribe`. The client SDK chooses among the modes an event type advertises and runs the loop. The model sees only the events that arrive.

Rafael can delete the paragraph about delivery mechanics and use the prompt to describe how the agent should respond to a push once one is delivered.